**Q: My teammate's plan approval prompt in Claude Code says "Yes, and use auto mode". Mine says "Yes, auto-accept edits". Is my install broken?**

No, the wording of that option depends on the session. When Claude presents a finished plan in Claude Code's plan mode, the option normally reads **Yes, and use auto mode**. Auto mode is the permission mode in which a classifier model reviews actions in your place. If auto mode isn't available to your session, the same slot reads **Yes, auto-accept edits**, which is what you're seeing.

A third wording exists too. A session started with bypass permissions enabled shows **Yes, and switch to BYPASS PERMISSIONS (no further prompts) for this session** in that position. Read the label before approving, because it describes the permission mode the session moves into.